An engineer who wants code changes checked for security, performance, correctness and style can hand them over as a pasted diff, as a pointer to files, or as a pull request link. The result is a structured review of those changes. In Anthropic's knowledge-work engineering plugin, which is built primarily for Cowork and also runs in Claude Code, the slash command that does this is `/review`.